A request that uses the MCP connector can succeed on Claude Opus 5.5 or Claude Sonnet 5 and then return a 400 error on Claude Opus 5.6. One place to look is the name given to the MCP server. Short names limited to ASCII letters, digits, hyphens, and underscores are safe as they are, `example-mcp` among them. Claude Opus 5.6 refuses certain others, including the colon-containing name `localhost:8080`.